The Projects setting on Claude Enterprise plans controls the new version of projects, which is in public beta. It stays off throughout the beta until someone with the right role turns it on: an Owner, a Primary Owner, or a user whose custom role has Owner access. Admins can view the setting but can't change it, and the same limit applies to custom roles that can manage members.